**Q: In Claude Code's merge mode for managed settings, who wins for plain values like `model` or `cleanupPeriodDays`? Do the sandbox objects get merged field by field?**

With `managedSourcesBehavior` set to `"merge"` (Claude Code v2.1.242 or later), strings, numbers and Booleans that no other rule covers take their value from the highest source that sets them. `cleanupPeriodDays` and `model` are examples. If the top source omits `model`, the next source that sets it supplies the value.

Two sandbox keys, `sandbox.credentials.awsPairs` and `sandbox.ripgrep`, aren't merged piece by piece. Claude Code takes each one whole from the highest source that sets it, without combining entries or fields from lower sources. Taking those two keys whole requires Claude Code v2.1.257 or later.